# Questions and Answers for Reviewers of `/revise-claude-md`

These answers are for anyone assessing `/revise-claude-md`, a slash command in the claude-md-management plugin from Anthropic's claude-plugins-official GitHub repository. The command records session learnings in CLAUDE.md, the project memory file used with Claude Code.

**Which tools does the command declare?**
Its frontmatter, the metadata block at the top of the command file, lists three of them:

```
allowed-tools: Read, Edit, Glob
```

**How does it discover the files it might update?**
The command supplies a shell search that looks for two filenames, `CLAUDE.md` and `.claude.local.md`, and limits the output to 20 lines:

```bash
find . -name "CLAUDE.md" -o -name ".claude.local.md" 2>/dev/null | head -20
```

**What is Claude told to leave out of its drafts?**
Three kinds of content are excluded. Explanations should not be verbose, information that is obvious should not be written down, and one-off fixes that are unlikely to recur should be skipped.

**What does a proposal look like?**
Each addition appears under a heading that names its file, followed by a one-line reason and a `diff` code block in which the brief new line starts with `+`:

````
### Update: ./CLAUDE.md

**Why:** [one-line reason]

```diff
+ [the addition - keep it brief]
```
````

A reviewer can therefore see three things for every proposed change: the file it would touch, the reason Claude gives for it, and the exact text that would be added.